At a consultancy with a mixed fleet, Fatima pointed the desktop app at a gRPC receiver. Chat activity arrives from some non-Windows laptops, but never from Windows machines or from laptops that use the office proxy.

This pattern matches the gRPC fallbacks in Claude Desktop on third-party (3P). When `otlpProtocol`, the transport key for the OpenTelemetry export, is `grpc`, sessions in the Claude tab export over `http/protobuf` instead on Windows. On other platforms they do the same whenever the Claude Code engine is given an HTTP proxy. That proxy can come from the operating system's proxy settings, from a pinned proxy, or from `HTTPS_PROXY`/`HTTP_PROXY` in a Claude Code settings file.

The fallback keeps the same `otlpEndpoint`, so those sessions can't reach a gRPC receiver. Fatima sets `otlpProtocol` to `http/protobuf` and points `otlpEndpoint` at the collector's OTLP/HTTP receiver, conventionally on port 4318.